**`CLAUDE_CODE_ATTRIBUTION_PROJECT` in Claude Code**

`CLAUDE_CODE_ATTRIBUTION_PROJECT` is an environment variable that holds the ID of a claude.ai Project for usage reports. Set it before Claude Code starts. It is the way to apply a Project to a one-shot `claude -p` run or to teammates running in split panes.

```bash
export CLAUDE_CODE_ATTRIBUTION_PROJECT=4b1d7e2a-9c3f-4e8a-b6d1-2f5a7c9e0b13
claude -p "Summarize this repository"
```

Reporting usage by Project requires a Claude Enterprise plan and an organization that is eligible for Project tags.